A real-estate platform's listing agents obtain model-proxy tokens from an OAuth server whose responses report a far shorter `expires_in` than the expiry written inside the token. The server replaces tokens more often than the developer expected, and the identity team says the token's own claim is the accurate one.

On a self-hosted Claude Managed Agents server with `inference.provider: gateway` and `inference.credentials.supplier: oauth_exchange`, `inference.credentials.exchange.expiry` sets where the server reads a token's lifetime. The default, `expires_in`, takes whichever comes earlier: the response's `expires_in` or the token's `exp` claim. That explains the early replacement. The other value, `jwt_exp`, uses the `exp` claim alone.

```yaml
inference:
  credentials:
    exchange:
      expiry: jwt_exp
```

The environment variable for this setting is `CMA_INFERENCE__CREDENTIALS__EXCHANGE__EXPIRY`.